To save setup time, an operations engineer at a ticket-resale marketplace proposes storing a permanent organization admin credential in the environment of the build machine that all teams share. His reasoning is that only the Anthropic provider will ever look at it.

That assumption doesn't hold in Terraform. Provisioners, external data sources and other providers in the same configuration can read credentials from the environment. For that reason, a long-lived organization admin credential for the Anthropic Terraform provider doesn't belong on a shared runner.

The Claude API offers two other routes to organization resources. An organization admin can sign in at a terminal with `ant auth login --profile admin --scope org:admin` and apply there. For automation, a Workload Identity Federation profile works when its rule grants `org:admin` and targets a service account whose `organization_role` is `admin`.